Granting someone viewer, commenter, or editor access to a Claude Design project leaves a record in the Claude Compliance API feed at `GET /v1/compliance/activities`. Access groups, reported as "compartment", are always limited to viewing. The record states the project, the member's identifier and kind, and the role, under the object name `DesignProjectMemberAdded`:

```json
{
  "type": "design_project_member_added",
  "design_project_id": "design_proj_01HX...",
  "principal_id": "user_01HX...",
  "principal_type": "account",
  "role": "editor"
}
```